**Finding the ledger invoice behind an Airwallex invoice**

Linking an Airwallex invoice to the business's ledger cannot rely on the Airwallex number, because identifiers such as `INV-XXXX-0002` are assigned by Airwallex and match nothing in the ledger. The first place to look is the invoice's `metadata`, which stores the ledger invoice number. Subscription-generated invoices often lack `metadata`; for an invoice without it, the tool `retrieve_billing_customer` resolves `billing_customer_id`, and the match rests on customer, amount and due date together. This order of matching is specified by invoice-chase, a skill in Anthropic's small-business plugin.